**Q: The Zoom MCP server returned a recording resource with a direct URL in it. That link should download for anyone without authentication, shouldn't it?**

It shouldn't be assumed to. According to the zoom-mcp skill in the Zoom plugin for Claude, the URL is not public by default. When a returned recording resource includes a direct URL, the skill says to fetch it with the same bearer token, meaning the access token you already use for the Zoom MCP server.

So if `get_recording_resource` hands back a direct URL, send that token along with the download request instead of treating the URL as an open link. The instruction is conditional: it applies when a resource includes a direct URL.